Every morning Diego opens his team's issue tracker, copies a ticket's text, and pastes it into Claude Code. The tracker is already connected through an MCP (Model Context Protocol) server, so he suspects there is a shorter route.

If that server exposes MCP resources, he can reference them with @ mentions, much as he references files. Typing `@` in the prompt lists the available resources from all connected MCP servers, alongside files in the autocomplete menu. Resource paths are fuzzy-searchable there, so part of a path is enough to find an entry. A finished prompt looks like this:

```text
Can you analyze @github:issue://123 and suggest a fix?
```

One exception matters if Diego later moves this into a script. With `claude -p`, a resource mention stays plain text.